A CMEK key (customer-managed encryption key) on Claude Platform encrypts message content, files, and attachments. Sending a file inline with a request and uploading it with the Files API lead to the same protection. Backups and snapshots inherit the key as well. The limit is timing: data written before the key took effect remains encrypted with Anthropic's key.